# How to sign in to the Claude Console for Claude Platform on AWS

Organizations on Claude Platform on AWS use the standard Claude Console at platform.claude.com. Access to it is federated through AWS IAM, so the sign-in begins in AWS.

1. Assume an IAM role that has the `aws-external-anthropic:AssumeConsole` permission.
2. In the AWS Console, go to the Claude Platform on AWS page.
3. Choose **Admin** or **Developer**, then click **Sign in**.

The AWS Console then issues a JWT and redirects your browser to `platform.claude.com`. If this is your first sign-in, your Claude Console user is provisioned just-in-time.

## Confirm where you landed

Look at the bottom-left of the sidebar for the **Account managed by AWS** indicator. It appears when you sign in from the AWS Console, and the Console is scoped to your Claude Platform on AWS organization.

## What your choice in step 3 gives you

Admin opens every Claude Console page and setting that is available for Claude Platform on AWS. Developer gives read access to usage, cost, and rate limit information. For pages such as **Workspaces**, **Agents**, and **Credential vaults**, your principal's IAM policies decide what you can view and manage under either role.

## Pages you won't find

Three pages are unavailable for Claude Platform on AWS:

- **API keys:** manage keys in the AWS Console under **Claude Platform on AWS → API keys**.
- **Members:** AWS IAM manages access.
- **Claude Code:** look for Claude Code usage on the **Usage** page.